**Briefing: Running the Room in a Diligence Session**

The `dd-meeting-prep` skill, found in the private-equity plugin of Anthropic's anthropics/financial-services repository, pairs its question lists with advice on conducting the meeting.

*Length.* Its instruction is: "Keep the question list to 15-20 max — you won't get through more in a 60-90 min session".

*Order.* Open-ended questions come first. Management should be allowed to talk, with follow-ups on specifics afterward.

*Tone.* The skill says "Don't lead the witness" and calls for neutral questions instead of "isn't it true that...".

*Notes.* Body language and confidence levels are recorded along with the answers.

*Close.* Every session ends with "What haven't we asked about that we should?"

The suggested management questions show the neutral style. In Revenue & Growth, management is invited to walk through revenue by customer, segment and geography, to separate price, volume and new customers as growth drivers, to describe the sales cycle and win-rate trend, and to name the biggest opportunities in the next 3-5 years. Competitive Positioning asks who wins the deals the company loses and why, what its moat is and how defensible, and how customers weigh it against alternatives.

Financial Deep-Dive includes "Walk us through the margin bridge — what's changed and why?", then one-time or non-recurring items, maintenance versus growth capex (capital expenditure), and working capital seasonality. Forward Look covers the budget or plan for next year, "What assumptions are you most/least confident in?", and what would have to go right or wrong to significantly beat or miss plan.